**Q: Just installed Claude Code and I can't find a settings file anywhere. Did the install break?**

Nothing is broken: installing Claude Code doesn't create any settings file. One exists only if it came from somewhere else.

Managed settings, such as `managed-settings.json`, are deployed by your organization, and you neither create nor edit them. The shared project file, `.claude/settings.json`, may already be committed in a project that uses Claude Code. If the project has none, create it at that path in the project folder.

The two personal files, `~/.claude/settings.json` for all your projects and `.claude/settings.local.json` for a single project, appear when you create them or when Claude Code writes them for you.